Anyone expecting the word "beta" in the path of the Claude API's agent listing call will not find it there. The request is a `GET` to `/v1/agents`, addressed to the host `api.anthropic.com`, and what marks it as a beta call is the `Anthropic-Beta` header. In the `ant` CLI, that header corresponds to the `beta:` prefix on the resource name, so the request is issued by this command:

```bash
ant beta:agents list
```

Adding the `--debug` flag prints the path and the header to stderr.